**Tool additions, removals and fallbacks across two C# SDK releases**

Support for adding and removing tools reached the Anthropic C# SDK in two steps. On 2026-07-24, release 12.39.0 delivered tool addition/removal blocks and `tool_change` events, along with two fallback changes: more client-side fallback credit token types and a server-side fallbacks default option. On 2026-08-07, release 12.40.0 followed with the beta named `mid-conversation-tool-changes-2026-07-01`.